**Assuming someone else checked the setup**

Dmitri connects both a gateway and an OAuth server so that Claude can serve his sports club federation's staff in Slack. The console accepted both, and he tells his director that Anthropic has vetted the configuration.

He needs to correct that. With Claude Tag's Federated agent access, which has Claude present short-lived signed tokens, Anthropic doesn't review your gateway, trust policy, or authorization server.

When you connect a gateway, the console offers a connection check. It confirms that the gateway rejects a token whose subject, the field naming the organization and agent, isn't your organization. The AWS role, Google Cloud identity, and authorization server types have no connection check, though AWS roles have a separate **Check trust policy** tool for a pasted policy. Dmitri verifies the rest himself with the steps on each connection type's setup page.